**Cloud gateway** sign-in in the Claude Code VS Code extension lets you sign in to a Claude apps gateway from the extension's chat panel, the panel that sits beside your files. It applies when your organization runs such a gateway. Two conditions come first: the gateway URL has to be set on your computer already, and Claude Code has to be v2.1.316 or later. A Claude apps gateway is one of four ways to use the extension, alongside a claude.ai subscription, a Claude Console account, and a third-party provider.